**What `reachable` in a sandbox probe predicts**

Seeing `reachable` after probing an address from a sandbox pod means that self-hosted Claude Managed Agents would refuse to start a sandbox, because an address that should be blocked is open. Operators on Kubernetes look for this word before an upgrade in `closed` or `gateway` egress mode. They choose a running sandbox pod where no session has run a command, then try every address and port that their mode covers. For Amazon VPC's DNS, the probe is:

```bash
kubectl -n cma exec <pod-name> -c worker -- nc -z -w 3 169.254.169.253 53 && echo reachable
```

This `nc` command mirrors the sandbox's startup check.